# Design note: shared configuration for services on Claude Models on Google Cloud (Anthropic managed)

Our services call Claude Models on Google Cloud (Anthropic managed) through the beta SDK client in several languages, and operators use the `ant` CLI.

**Environment by default.** Deployments export `ANTHROPIC_GOOGLE_CLOUD_PROJECT` and `ANTHROPIC_GOOGLE_CLOUD_WORKSPACE_ID`. We leave `ANTHROPIC_GOOGLE_CLOUD_BASE_URL` unset, so the client builds the URL from project, location and workspace ID. With no base URL, a missing workspace ID makes the client raise an error for routes that need one.

**Overrides in code.** Constructor values beat environment variables, so a service that needs another workspace passes it explicitly. Python calls the options `project` and `workspace_id`, while TypeScript and PHP name the second one `workspaceId`. Go uses `Project` and `WorkspaceID`. Java and Rust share `.project()`, paired with `.workspaceId()` in Java and `.workspace_id()` in Rust. C# has `GoogleCloudClientOptions.Project` and `GoogleCloudClientOptions.WorkspaceId`.

**CLI.** The equivalent flags are `--google-cloud-project`, `--google-cloud-workspace-id`, `--google-cloud-location` and `--google-cloud-base-url`. Runbooks always set the project, workspace ID or location, since the CLI needs one of them to use this offering. A shell holding only `GOOGLE_CLOUD_PROJECT`, only the base URL, or both of those does not select it.

**Model validation.** Configuration accepts the IDs the offering lists:

- The Opus IDs are `claude-opus-5-6`, `claude-opus-5-5`, `claude-opus-5`, `claude-opus-4-8`, `claude-opus-4-7`, `claude-opus-4-6` and the deprecated `claude-opus-4-5-20251101`.
- The Sonnet IDs are `claude-sonnet-5-6`, `claude-sonnet-5-5`, `claude-sonnet-5` and `claude-sonnet-4-6`.
- The Haiku IDs are `claude-haiku-5-5` and `claude-haiku-4-5-20251001`.
- The Fable IDs are `claude-fable-5-2`, `claude-fable-5-1` and `claude-fable-5`.
- The Mythos IDs, all with limited availability, are `claude-mythos-5-2`, `claude-mythos-5-1` and `claude-mythos-5`.